**Q: Another company already lists `acme-notes` in the Claude plugin directory. If I drop the hyphen or capitalize it, that's technically a different name, yes?**

No. The directory treats a name that differs only in capitalization or punctuation as the same name, so `acmenotes` and `Acme-Notes` both collide with `acme-notes`. A name that another organization's plugin already uses blocks submission in the developer portal with **Name is taken**.

A name that is different but still looks alike gets a softer result: the version is held for a reviewer with **Name may be confused with an existing listing**. A hold isn't a rejection. You can submit, an Anthropic reviewer reads the version before it can go live, and the scan can raise the same hold on each new version.